**Comparison: Claude Cowork's built-in browser and Claude in Chrome**

With Anthropic's announcement of August 26, 2026, Claude Cowork gained a second way to use the web. The Claude in Chrome extension, which gives Claude access to the user's own browser, had until then been the only one. Anthropic added a built-in browser on the reasoning that many web tasks need a browser but not the user's browser in particular.

| | Built-in browser | Claude in Chrome |
|---|---|---|
| Intended use, per Anthropic | Web tasks handed to Claude while the user keeps working | The page already open, with accounts already signed in |
| Example tasks | Gathering research for a report; collecting the month's invoices from a vendor portal | Updating a CRM; working through an inbox; editing the document in front of the user |
| When it is the default | When the user does not already use Claude in Chrome | When the user already uses it; it keeps working as before |
| From the web | Works only while the desktop app, where it lives, is open and online | Remains the way to give Claude a browser when there is no desktop app |

The choice can be changed at any time in Settings → Cowork → Preferred browser. A phone can also drive the built-in browser, under the same condition that the desktop app is open and online.

On safety, the built-in browser runs the same safeguards as Claude in Chrome, among them checks that review Claude's actions against the user's request. According to Anthropic, these measures meaningfully reduce the risk of prompt injection (instructions hidden in a page that try to redirect Claude) but can't eliminate it, so it recommends starting on trusted sites.